Roughly 30% is the improvement Anthropic reported in Claude's ability to tell when it should speak up unprompted in a Slack channel and when it should not. The figure covers both sides of the decision, responding and holding back. Anthropic gave it on August 13, 2026, for the update that let Claude Tag, its product for adding Claude to Slack, draw on context from across the channel.